Even an identical system prompt can fail to produce cross-user hits in Claude's prompt cache if the content rendered before it differs. The first thing in a rendered Claude API prompt, at position 0, is the list of tool definitions. Users who receive different tools therefore diverge from the very start of the prefix, and no cached content is shared between them. The pattern to search for is a per-user tool builder, such as the Python argument `tools=build_tools(user)` where the returned set changes with the user.